**Q: Am I right that the Claude Code Action weekly maintenance example gets broader write access than the checklist review example?**

Yes. In the solutions guide of `anthropics/claude-code-action`, the weekly maintenance workflow grants `contents: write`, `issues: write`, `pull-requests: write` and `id-token: write`, while the checklist review has `contents: read` and no `issues` permission. Maintenance also checks out with `actions/checkout@v6` at `fetch-depth: 0`, where the checklist review uses `fetch-depth: 1`.

```yaml
permissions:
  contents: write
  issues: write
  pull-requests: write
  id-token: write
steps:
  - uses: actions/checkout@v6
    with:
      fetch-depth: 0
```

Its `claude_args` input allows the `Read` tool plus Bash patterns for `npm`, `gh issue` and `git` commands:

```yaml
claude_args: |
  --allowedTools "Read,Bash(npm:*),Bash(gh issue:*),Bash(git:*)"
```